Opening a full-page Zoom meeting with the traditional Zoom UI takes three stages in the Zoom plugin's Embed Meetings guide. First the app loads dependencies, then it initializes with a `leaveUrl`, and it joins from within the `success` callback of the init call. Every one of these methods belongs to the `ZoomMtg` object from `@zoom/meetingsdk`, and the mode they set up is the Zoom Meeting SDK's Client View.

```javascript
import { ZoomMtg } from '@zoom/meetingsdk';

// Load dependencies
ZoomMtg.preLoadWasm();
ZoomMtg.prepareWebSDK();

ZoomMtg.init({
  leaveUrl: 'https://your-app.com/meeting-ended',
  success: () => {
    // call ZoomMtg.join() here
  }
});
```